Interleaved thinking ships as part of adaptive thinking in both APIs that offer it, the Messages API and Managed Agents. It lets Claude reason about a tool's result before the next call or the answer. The two products differ in how it is enabled. The Messages API has it on by default, on models such as Claude Opus 5.6. Managed Agents sets adaptive thinking itself, so there the feature is always on. Claude Opus 4.5 and Claude Haiku 4.5 are exceptions: they need the deprecated extended thinking and a Messages API beta.